A release engineer at a university is about to ship a page that loads Zoom's chat assistant, and he wants a short list of things to confirm before it goes live. His team writes such lists for every launch, but this is their first Zoom Virtual Agent integration on the web.

The web reference map in the virtual-agent skill of the Zoom partner-built plugin, found in Anthropic's knowledge-work-plugins GitHub repository, names three items to keep in preflight checks, meaning the checks run before launch:

1. The script host, where the Virtual Agent script is loaded from.
2. The CSP (Content Security Policy) of the site.
3. Environment alignment between `us01` and `eu01`.

He adds all three to the release checklist, making sure the environment values line up as either `us01` or `eu01`. The SDK reference is at https://developers.zoom.us/docs/virtual-agent/web/reference/.